# Troubleshooting chats and skills moved from the Claude Science app to Claude

**The middle of a long chat is missing.** Very long chats added to Claude show only their first and newest messages. The full text is a file in the project.

**A chat arrived as a text file.** A chat that can't be added as a chat comes as a text file in its project.

**A moved chat can't be continued.** Moved chats normally continue where they left off. The exception is an organization that uses Claude Science in Cowork only.

**Claude doesn't add to project memory.** In moved chats, Claude can read project memory but can't add to it. New chats in the project use it. If memory is off in a moved chat, start a new chat in that project.

**A moved file over 30 MB can't be used.** Start a new chat in the file's project.

**A Specialist or skill is turned off.** It arrives off if it was off in the app or had restrictions there that can't carry over. Turn it on in Plugins or Customize, whichever your sidebar shows.

**One step of a Specialist or custom skill doesn't run.** The instructions are kept, but steps built on tools that only the app had, such as its environment manager, may not run in Claude. Ask Claude for another way to do that step.

**Auto-review never starts.** Auto-review, which has Claude check its work automatically, is off in Claude until you turn it on, whatever its setting was in the app. A Team or Enterprise admin must allow it first. It runs when Claude finishes an analysis, not partway through, and it draws down usage faster. If it doesn't run in a moved chat, start a new chat. With it off, you can still run the Reviewer on demand.